The shutdown that precedes a database swap on Kubernetes covers everything in a self-hosted Claude Managed Agents deployment, in a fixed order. First stop the dispatcher, the component that manages sandboxes, and end the sandbox pods. Then stop the servers. Only after that do you rename the current database and the one restored from backup. Skipping the shutdown can cost sessions created since the backup their files before you have copied them.